Tom tunes and repairs pianos alone. He keeps no customer database and has no accounting software connected, so he assumes any help with sorting inquiries is closed to him.

The speed-to-lead skill in Anthropic's Small Business plugin covers his case directly: "Zero connectors is a supported path, not a degraded one." With no CRM and no accounting connector, Claude is told to try two paths, in order. First, it asks Tom for a rough sense in a couple of lines: what he takes on, who he takes it on for, how far he travels, and what is too small to be worth it. Two lines is enough to sort on, and the skill warns against turning this into a questionnaire. Second, if Tom would rather not answer, Claude drafts the criteria from the inquiries themselves (services asked about, locations, sizes) and confirms the draft once. Both paths end in a written draft and one correction pass.